A user who wants commits, pushes, `terraform apply` and remote writes to wait for a typed yes can find that behavior described in a Claude marketplace plugin. The listing says that a guard stops those four kinds of action, and that typing yes is what releases them. This guard is one of the features of Scapegoat, a plugin for consistent code with Claude.